`model` is the model identifier parameter of Update Agent (`POST /v1/agents/{agent_id}`) in the Claude Managed Agents beta. It accepts one of two forms: a model string such as `claude-opus-5-5`, or a `model_config` object that gives additional configuration control. The parameter is optional, and leaving it out preserves the agent's current model. Unlike `system` or `description`, it cannot be cleared.